**Solo developer, no appetite for infrastructure. Which Claude product fits?**

*I want to spell out what an agent does and leave the loop that drives it to somebody else. Does that exist on Claude Platform?*

Claude Managed Agents matches that need. It is a hosted product: Anthropic runs the agent loop and provisions a sandboxed container per session, where a session is one run and the container is where the agent's tools execute. Your share of the work is definition. You write an agent config (tools, skills, model, system prompt) and an environment config (the sandbox).

Should you later want the tools to execute on a worker of your own instead of in Anthropic's container, a `self_hosted` environment is the option for that.